**`serverUrl` patterns with no path**

A `serverUrl` entry in Claude Code's MCP allowlist or denylist doesn't need a path. When the pattern leaves it out, any path matches. As `allowedMcpServers` entries, these two have the same effect: each allows every path on `mcp.example.com`, and each does so on port 443 only, because the hostname is written out in full and no port is given.

```json
{ "serverUrl": "https://mcp.example.com" }
{ "serverUrl": "https://mcp.example.com/*" }
```